Mei, a computer science student, is writing her first Zoom App for a campus debate club. She has an empty JavaScript file and wants to know which lines belong at the very top before she writes any sign-in logic.

The In-Client OAuth example in the partner-built Zoom plugin (zoom-apps-sdk skill, in Anthropic's knowledge-work-plugins repository) begins its frontend by importing `zoomSdk` from the `@zoom/appssdk` package. Its first action is a call to `zoomSdk.config()`:

```javascript
import zoomSdk from '@zoom/appssdk';

async function init() {
  await zoomSdk.config({
    capabilities: ['authorize', 'onAuthorized', 'getUserContext'],
    version: '0.16'
  });
}
```

The `capabilities` array lists `authorize` and `onAuthorized`, the method and the event that the sign-in flow later uses, plus `getUserContext`. The version is the string `'0.16'`. In the example, the status check, the event listener and the `authorize` call all come after this configuration step.